Aaron Dignan, Rocket Money's VP of Product & AI, set out the standard for the company's Claude-based financial agent Rowan in these words: "We're in finance. Our bar for accuracy needs to be 100%." An agent that moves real money has to be right every time, and that requirement shaped how the Rocket Money team built Rowan.